**Which ID comes first when working with one Claude Tag bundle credential**

Fetching, changing or removing a single credential of a Claude Tag bundle uses a path with two IDs: /v1/organizations/claude_tag/bundles/{bundle_id}/credentials/{credential_id}. Although the bundle ID appears earlier in that URL, the Anthropic TypeScript SDK expects the credential's ID as the first positional argument. Passing `bundleID` there is correct only for `create` and `list`. The beta methods that lead with `credentialID` are `retrieve`, `update` and `delete` on `client.beta.organization.claudeTag.bundles.credentials`.

```typescript
const { credentials } = client.beta.organization.claudeTag.bundles;

await credentials.retrieve(credentialID, { ...params }); // GET, BetaClaudeTagBundleCredential
await credentials.update(credentialID, { ...params });   // POST, BetaClaudeTagBundleCredential
await credentials.delete(credentialID, { ...params });   // DELETE, BetaClaudeTagDeletedBundleCredential
```